**Code review: a status line in the system prompt of a Claude Messages API agent (Python)**

This helper builds the prompt text for each request of a long conversation with prompt caching on:

```python
def build_texts(status_line, base_system, user_text):
    system_text = status_line + "\n" + base_system
    return system_text, user_text
```

**Blocking: the status line defeats the cache.** Anthropic's October 2026 test used a conversation of about 101,000 tokens on Claude Fable 5.1, Claude Opus 5.5, Claude Sonnet 5.5, and Claude Haiku 5.5, with no tools, the 5-minute cache, a system prompt breakpoint, and automatic caching. Putting 25 tokens at the front of the system prompt produced no cache read and a 101,000-token write, and so did putting them at its end. A one-time addition at the end was at least read by the next request, as were a mid-conversation system message and a top-level effort change. A fresh status line at the front triggered the full write again.

**Suggested fix:**

```python
def build_texts(status_line, base_system, user_text):
    return base_system, user_text + "\n" + status_line
```

At the end of the newest user turn, the line left all 101,000 tokens readable, and only the new text was written. A mid-conversation system message behaved the same way.

**Cost.** At list prices, the prompt side of one request with a system prompt edit was $0.50 on Claude Opus 5.5 and $0.25 on Claude Sonnet 5.5, against $0.020 and $0.010 with a system message. Effort changes showed a similar gap: $0.41 and $0.20 at the top level, $0.020 and $0.010 per message.

**Error risk.** When a request sends an earlier thinking block back, a system prompt edit can get a 400 error from prefix checks on all four models on the Claude API. The October test left `prefix_mismatch_behavior` unset, and its failing thinking blocks were let through.